The finance director at a furniture retailer will not let her staff rely on an automated assistant's numbers until she knows how often it is right. Her controller, Dev, already has a list of questions whose correct answers are known, and he needs a way to grade the assistant against it.

If the assistant was built with Atlan's Analytics Agent plugin from the Claude marketplace, the accuracy-check skill does this job. It tests the user's agent on an eval set, which is a list of questions with known answers. It then scores the agent and explains each wrong answer. The skill is used when someone asks to test or score accuracy, so Dev can ask for the agent's accuracy to be scored. He gets a score to report to the director and an explanation for every miss.